**The pause between two requests: how waiting works with Claude's async tools**

With async tools on the Claude Messages API (Claude Opus 4.8 and newer models, no beta header of their own), the waiting happens in the application. Consider an agent on `claude-opus-5-6` whose custom `run_tests` tool takes 4 minutes. The request declares the wait tool in `tools`. Claude has called `run_tests` with the ID `toolu_01`, and the application has answered with `status: "running"`.

One possible response to that second request is a short remark followed by a call to `wait`. The call is a normal `tool_use` block, and its input is empty. From then on no request is open, and the application leaves the `wait` call unanswered until the tests finish.

The third request carries the same `tools` and the whole history. Its first three messages are those of the second request: the user's task, the `run_tests` call and the running result. Two more bring the total to five:

```json
{ "role": "assistant", "content": [
  { "type": "text", "text": "The tests are running." },
  { "type": "tool_use", "id": "toolu_02", "name": "wait", "input": {} }
] },
{ "role": "user", "content": [
  { "type": "tool_result", "tool_use_id": "toolu_02", "content": "A result arrived." },
  { "type": "tool_result", "tool_use_id": "toolu_01", "content": "227 passed, 1 failed: test_login" }
] }
```

The last message settles two calls at once. Its first block answers `wait`, and its second block delivers the test outcome under `toolu_01`, the ID of the original call, not under the ID of the wait call.

Calling `wait` is not the only possible response. Claude may call other tools instead, or end its turn with a message for the user, and in both cases the application still sends the test result when it is ready.